**Q: I set up a few routines in Claude Code a while back. Can I see and manage them from the terminal, or is it web only?**

You can manage them from the Claude Code CLI. Routines are now called cloud scheduled tasks: saved configurations of a prompt, repositories and connectors that run automatically in the cloud. In Claude Code they are in research preview, so behavior may change. Three commands cover the basics:

```
/schedule list
/schedule update
/schedule run
```

`/schedule list` shows your scheduled tasks, `/schedule update` changes one of them, and `/schedule run` starts one immediately. The feature is available on Pro, Max, Ultra, Team and Enterprise plans, and the same tasks can be managed on the web at claude.ai/code/routines.